A freelance data engineer moves between sessions on his own computer and sessions that run in the cloud, and he notices that the routines Claude offers differ between the two. In the Code tab of the Claude Desktop app, these routines are skills, and two sources are involved. Local sessions load personal skills from `~/.claude/skills/` and, in addition, the skills enabled for his claude.ai account. Cloud sessions load the claude.ai account skills instead of `~/.claude/skills/`, so a skill kept only in that folder won't appear in the cloud. To have a skill in both environments, he enables it for his claude.ai account. One exception applies: if his organization sets `disableSideloadFlags`, local sessions don't load the claude.ai account skills.